Claude Console supports two activities for a ticket routing project: building the workflow and evaluating it. A ticket routing workflow here is one in which Claude classifies customer support tickets by intent, urgency or other criteria so that they can be routed. You can begin both the building and the evaluating in the Console, which is reached at https://platform.claude.com/dashboard.